**If I block a parent label in Claude, everything nested under it is blocked automatically, correct?**

That's not the case. In sensitivity label blocking (beta, Enterprise plans), sublabels are separate from their parent Microsoft Purview label. Blocking the parent doesn't block them, so select each sublabel you want blocked as well. Sublabels added later aren't blocked automatically either, which means you need to add them to the list yourself.

A related limit concerns content from elsewhere. Only your own tenant's labels work. A file or email labeled by another Microsoft Entra tenant carries that tenant's labels, so your list doesn't match it.